A financial firm that wants tips on rolling out Claude internally, examples from customers across the financial industry, and a walkthrough of each Claude product can find all three in one Anthropic document. That document is the guide titled "Claude for the financial industry," whose foreword lists these as its contents.